**Command line for the preserved-thinking self-test? And can I see the 400 instead of a drop?**

Both forms are below. Substitute the id of the Claude model you target, which must have preserved thinking (for example, Claude Fable 5.2):

```text
python3 shared/preserved-thinking-migration/drop_block_probe.py --self-test --model <the target model id> --yes
python3 shared/preserved-thinking-migration/drop_block_probe.py --self-test --model <the target model id> --yes --mode error
```

The self-test mints a thinking block, replays it unedited, then replays it with the first user message changed. With the first command, that last replay should report a dropped thinking block. Adding `--mode error` changes the expected outcome: the Claude API rejects the edited replay with a 400. Each run sends three billed requests.